The facebook-ads-account-audit skill belongs to Facebook Ads Optimizer - Automations.app, a plugin in the Claude marketplace. It works from exports of Meta/Facebook Ads Manager and audits them for three things: performance changes, funnel problems and priorities. Its listing recommends it when diagnosing rising CPA (cost per acquisition), lower ROAS (return on ad spend), or weaker lead quality.